**Q: What did Praxis AI gain by running Claude inside its own AWS setup?**

CEO David James Clarke IV listed four gains in Anthropic's case study on Praxis AI, the education company that builds digital twins of professors. Delivering Claude from within Praxis's AWS infrastructure via Amazon Bedrock, he said, improved middleware performance, allowed the business to scale faster, enhanced security and decreased costs. He quantified the scaling as "15x usage in 6 months." The case study attributes that growth to an architectural choice: all of Praxis's key services are housed within the same AWS cloud instance.